**How does Claude Code find project skills in a git worktree? Our `.claude/skills` folder isn't in the worktree checkout at all.**

For a session in a linked git worktree, one you created with `--worktree` or `git worktree add`, Claude Code searches parent directories for project skills only as far up as the worktree root.

Your case has a fallback that depends on version. On Claude Code v2.1.277 or later, if the worktree checkout has no `.claude/skills` directory at its root, Claude Code loads the main checkout's project skills instead. The trigger is the absence of that directory at the worktree's root, so the fallback doesn't apply once the worktree has its own. If the skills aren't appearing, confirm that you are running v2.1.277 or later.